**How many database connections per server once we're off transaction pooling?**

*Sizing question. Three self-hosted Claude Managed Agents servers on Kubernetes, about to quit PgBouncer transaction mode before upgrading to 0.20.0. What connection limit?*

Allow 58 connections for each server on Kubernetes, so your three servers need 174. On Docker Compose the figure is 29 for each server. The allowance has to exist both in the database and in any pool in front of it.

Raise those limits first. Only then make the switch, which can take one of two forms: a direct connection, where the servers' connection string points at the database itself, or session mode, where you keep PgBouncer and change its mode. Requests can fail during the switch, so pick a quiet time.